**Q: Uptime is what I care about most for my chatbot on Amazon Bedrock, which runs Claude Haiku 4.5. Surely the pricier regional endpoint is the more reliable one?**

The extra cost buys something else. On Amazon Bedrock, for Claude Sonnet 4.5, Haiku 4.5, Opus 4.5 and later models, the global endpoint is the one built for maximum availability, because it routes requests dynamically. It's also the cheaper of the two types.

A regional endpoint costs 10 percent more, and what you get for it is guaranteed data routing through specific geographic regions. Choose it when that guarantee is a requirement. For an availability-first chatbot, use global.

Before you configure either type, check whether your application calls `bedrock-mantle` or `bedrock-runtime`, since the implementation details and code examples depend on which one you use.